A medical secretary has a stack of clinic letters and wants an AI to help tidy the wording. She would like the patients' details swapped out of the text first and put back once the editing is finished, and she would like that swapping to happen on her own computer.

Redacta, a plugin listed on the Claude marketplace at claude.com/marketplace/plugins/redacta, is built for this two-way job. It pseudonymises patient identifiers and personally identifiable information (PII) in text, meaning that it replaces them with labelled tokens, and it can restore them afterwards. Its listing describes it in one line: "Pseudonymise patient identifiers and PII in text, and restore them — on-device, nothing leaves your machine." The secretary can get the plugin through the "Add to Claude" link on that marketplace page.